"What if it pays the wrong supplier or emails a client something I'd never say?" A wedding florist asks this before letting any software near her accounts.

The Claude for Small Business plugin answers with approval mode, the state in which every one of its workflows starts. In approval mode Claude drafts and stages the work, and nothing sends, posts, or pays until the owner says so. The florist therefore approves each step that touches money or customers. A payment or a message to a client waits for her go-ahead.

Approval mode is the starting point, and the owner decides when to move past it. Once she trusts a particular workflow, she can let that workflow run on its own schedule.